`BetaTelemetryDestinationDisabledReason` explains why a telemetry destination is disabled in the Claude API's beta Telemetry Destinations endpoints. It is the `reason` of the disabled state. The value `caller` means that a caller disabled the destination. The values `sustained_failure`, `invalid_address` and `redirect` each mean that the API disabled the destination automatically, and they name the cause.